An integration developer at a media company added an extra beta header value to the Terraform definition of his agent memory container on Amazon Bedrock. Months later the API stops accepting that value, and he worries that editing the list will rebuild the store.

The list is the optional `betas` argument of `anthropic_beta_bedrock_memory_store` in the Anthropic Terraform provider. Its strings are sent in the `anthropic-beta` header. They are additions: `managed-agents-2026-04-01` is always sent, and the provider's own `betas` are sent too.

Changing only this list updates the resource in place, so the memory store is not replaced. For the case where the API stops accepting a value, the fix is to correct the list in the configuration and then run:

```shell
terraform apply -refresh=false
```

He removes or corrects the rejected entry in `betas` and applies with that flag.